**Earlier practice and AI-native practice at Anthropic, compared**

Jason Clinton, Anthropic's Deputy CISO, contrasted older security practice with Anthropic's current approach in his July 21, 2026 article on the company's software development lifecycle. The table condenses his account.

| Topic | Earlier practice | At Anthropic, July 2026 |
|---|---|---|
| What drives work | Lengthy planning cycles | Prototypes and dogfooding (internal adoption), more than planning |
| Roles | Frontend, backend and design as traditional roles | Those roles are blurred |
| Project security review | Caught issues before long, costly coding, saving months of re-development | A less critical architectural gate, since several prototypes of a major feature take hours |
| Secure coding guidelines | Difficult to enforce, rarely standardized | Encoded in CLAUDE.md files and references to org-wide skills |
| Apps from non-technical teams | Shadow IT plagued security teams | Nudges at pull-request time point them to an internal low-code app-hosting platform |

The guidelines row describes a closed loop. Code follows the encoded practices from the moment it is generated, and when an agent discovers a bug class, the relevant file is updated so the bug class does not recur in future code. Clinton adds a caution: this does not mean all code comes out perfect.

Some things carried over. Reviews and approvals keep humans in the loop, although agentic loops now drive them as well. The stages of the compressed lifecycle also retain names and purposes that a developer from a more traditional organization would recognize, and Anthropic's security team treats them as natural gates.